`CanAddRef()`, `AddRef()` and `Release()` are the reference-counting methods of `YUVRawDataI420`, the Zoom Video SDK's raw YUV420 frame object. The Zoom plugin's Linux guide uses them for asynchronous processing: check `data->CanAddRef()`, take a reference with `data->AddRef()`, and queue the frame. As the comment in the example says, `data->Release()` belongs later, after processing.

```cpp
void onRawDataFrameReceived(YUVRawDataI420* data) override {
    if (data->CanAddRef()) {
        data->AddRef();
        
        // Queue for background processing
        processing_queue_.push(data);
        
        // Later, after processing
        data->Release();
    }
}
```